Writing a dispatcher for browser tool calls, Inès wonders whether holding a key, hovering, running a script and pressing a key each need their own parser.

One parser serves all four. In the Claude Messages API, `BrowserHoldKeyToolUseBlock`, `BrowserHoverToolUseBlock`, `BrowserJavaScriptExecToolUseBlock` and `BrowserKeyToolUseBlock` carry the same fields:

- `type`, always `"tool_use"`
- `id`, a string matching `^[a-zA-Z0-9_-]+$`
- `caller`, which says who invoked the call
- `input`, the object for that action
- `name`, which is `"hold_key"`, `"hover"`, `"javascript_exec"` or `"key"` in the order above
- `toolset_name`, always `"browser"`

Inès can check `toolset_name` to confirm a browser call, switch on `name`, and then read `input` as `BrowserHoldKeyInput`, `BrowserHoverInput`, `BrowserJavaScriptExecInput` or `BrowserKeyInput`. The `id` may contain letters, digits, underscores and hyphens.